**Verify your domain(s)**, a step in setting up single sign-on (SSO), is where a parent organization verifies the email domains whose members get account-level activities recorded in the Compliance API Activity Feed. Subdomains are handled one by one, so verifying `example.com` leaves `eu.example.com` uncovered. Recording begins at the moment of verification, and earlier activity is not backfilled. Members on a domain that the organization cannot verify, such as `gmail.com`, do not have these activities recorded. If the parent organization requires SSO, a newly verified domain requires it too.